A Go service for a chess academy launches a sandbox per lesson review, and the coaching agent should load its notes on each player. Since the notes were added, every job fails at pickup with this log line:

```
the work item carried no sessions token
```

The Go SDK names this error `ErrSessionMemoryNoToken`. It appears in Claude Managed Agents self-hosted environments (beta) when a session has a memory store attached and the per-session `secret` did not reach the worker. With memory support enabled, the worker fails the work item instead of running without memory.

There are two possible causes. Either memory on self-hosted isn't enabled for the organization, or the spawn script didn't forward the `secret`. The academy has a spawn script, so it should forward `ANTHROPIC_WORK_SECRET` into the sandbox. If a worker that polls and runs in one process still logs the line, the team should contact support.